A winner who still had paid time left on an existing subscription got money back for it in proportion to the time remaining, which the rules called a pro-rata refund. A winner who was not paying was given four months of the Claude Max 5x Plan free of charge. Anthropic wrote both arrangements into the rules of the Claude 4 Invite Sweepstakes in 2025.